A logistics company's platform team keeps all its infrastructure in one large Terraform project and plans to fold in the storage setup that Anthropic supplies for Claude data. The Enterprise Frontier Safeguards (EFS) bucket file, downloaded from the Claude Console, is meant to be run differently.

It goes unmodified into a directory that contains nothing else, and each bucket gets a directory of its own. It needs Terraform 1.5 or later and AWS provider 5.x or 6.x; the file pins `>= 5.0, <= 6.75.0`. The credentials must belong to the AWS account that will own the bucket. In bash or zsh:

```bash
terraform init
AWS_REGION=us-east-1 terraform apply -var "bucket_name=<bucket name>" \
  -var "organization_id=<organization id>" -var "region=us-east-1"
```

If the Console's command names another region, that region replaces us-east-1. The team reads the plan before applying, and once the apply completes someone presses "Test setup" in the Claude Console.